Among all the events on a Claude API stream, which ones carry a tool's input? A Ruby loop needs a way to tell, because `stream.each` on a new stream created with `tools:` mixes raw events with helper events. In the Anthropic Ruby SDK the class to check for is `Anthropic::Streaming::InputJsonEvent`. Its `partial_json` value is only a fragment of the input, not the whole.

```ruby
stream.each do |event|
  if event.is_a?(Anthropic::Streaming::InputJsonEvent)
    print(event.partial_json)
  end
end
```